**Edit and Save changes on an existing KMS key**

**Edit** and **Save changes** are the buttons that open and commit a policy replacement in the AWS KMS console (https://console.aws.amazon.com/kms). To apply a workspace-limited policy to an existing key used for Anthropic CMEK (customer-managed encryption key), open the key and click the **Key policy** tab. Click **Switch to policy view** when it is offered. Then click **Edit**, replace the JSON with the new key policy, and finish with **Save changes**.